# Worked example: a baseline comparison for a project skill in Claude Code

Priya has just finished writing a project skill called `summarize-changes`. In the same Claude Code session she asks for a summary of her branch, watches the skill trigger, and likes the result. That observation proves little. A trigger shows that Claude found the skill, which is different from showing that the skill did what she intended. The session also still holds the context from authoring the skill, and such leftover context masks gaps in the written instructions.

She writes down two questions to measure separately:

1. Does Claude invoke the skill on the prompts where it should?
2. When Claude invokes it, does the output match what she expects?

A baseline comparison answers both. She collects a few realistic prompts, such as "what changed on this branch?", and runs each in a fresh session with the skill available.

For the second round the skill has to be turned off. Because this is a project skill, she uses the `skillOverrides` setting, which also works for personal skills:

```json
{
  "skillOverrides": {
    "summarize-changes": "off"
  }
}
```

Had a plugin provided the skill, she would have used `claude plugin eval`, which repeats each run with no plugin loaded. She reruns every prompt, again in fresh sessions, and compares the two sets of results.

Later she wants numbers, so she automates the loop with the skill-creator plugin. Its `benchmark.json` file aggregates pass rate, time and tokens for with-skill versus without-skill runs, letting her set the gain in pass rate against the extra tokens and time.